A hobbyist named Tomasz is building a small game. His project folder mixes source code, configuration files and notes, and he wants to know which of them will be covered if he adds Rust language support to Claude Code.

The plugin in question is rust-analyzer-lsp, from Anthropic's GitHub repository anthropics/claude-plugins-official. It is a Rust language server for Claude Code that provides code intelligence and analysis. Under "Supported Extensions", its README lists exactly one entry:

```
.rs
```

Tomasz can therefore sort his folder by file ending. A file whose name ends in `.rs` is of the supported type. His configuration files and notes carry other endings, and none of those appears on the plugin's list.